**When I report unparseable tool arguments back to Claude, must the result be JSON? Couldn't I just paste in the garbled text?**

JSON isn't required for the `content` of a `tool_result` in the Claude Messages API. A small wrapper still helps when fine-grained tool streaming (`eager_input_streaming: true`) leaves you with input you can't parse. Place the raw string under a single key:

```json
{
  "INVALID_JSON": "<the unparseable input you received>"
}
```

The wrapper does two things. It makes clear to Claude, with no ambiguity, that what reached your client was invalid JSON, and it keeps the original input intact for debugging. Serialize it to a string for `content` and set `is_error` to `true`.